Three admins share responsibility for a game studio's Claude Code self-hosted runners, and their handover notes keep missing things. Ravi, who takes the morning shift, wants a digest of what was changed overnight. The Claude Compliance API (`GET /v1/compliance/activities`) supplies it through four values for `activity_types[]`.

`claude_code_runner_pool_created`, `claude_code_runner_pool_updated` and `claude_code_runner_pool_deleted` record a runner pool being created, having its settings changed, or being deleted.

`claude_code_runner_pool_session_queue_updated` covers an admin changing a session's position in its pool's queue. The admin may have requeued the session onto a different runner, dismissed it from the queue, or re-admitted it for another runner provisioning attempt. When a developer asks why a session left the queue, Ravi checks this type first.